**Q: I'm new to this and want a short write-up on a crypto protocol, with citations so I can see where the claims come from. Does the Blockworks plugin for Claude have something for that?**

It does: the `/research` command. This command, included in the Blockworks plugin, researches a subject with Blockworks data and then writes a cited brief. The subject can be a crypto asset, a protocol or a topic, so a request about one protocol fits, and so does a broader theme. The plugin also contains crypto-research, which answers crypto questions with Blockworks data, but `/research` is the component whose description names a cited brief as its output.